An IDE plugin deletes stale file contents from old turns before resending a coding session. Users choose their own model, and the bug reports disagree: some always see a 400 and others never do.

Changing earlier turns is what the history-editing check looks for, and enforcement is decided per model. Claude Fable 5.2 and Claude Mythos 5.2 enforce it for every account. Claude Mythos 5.1 enforces it by default on the Claude API, Vertex and Foundry. On Claude Fable 5.1, edited history might or might not get a 400, though on Bedrock and Vertex the 400 does apply to accounts and projects that first used Claude there on or after August 31, 2026.

A missing error proves little, because editing earlier turns invalidates Claude Fable 5.1's thinking blocks (its saved reasoning) under "preserved thinking". The plugin should resend earlier turns unchanged.